An engineering lead is picking a language model for a product that must read structured data and call tools reliably. She asks what another company looked at when it made a similar choice.

Pelanor, a small European maker of a FinOps platform for understanding cloud spending, evaluated multiple AI models and selected Claude as its platform's foundation. According to Anthropic's case study, Claude 3 Opus showed superior performance to other leading models in Pelanor's evaluation in four areas: instruction following, schema comprehension (understanding how data is structured), optimal tool usage, and integration with structured enterprise workflows. The case study calls Claude Pelanor's reasoning engine. The engineering lead can borrow those four areas as a checklist, keeping in mind that the result describes Claude 3 Opus in Pelanor's own comparison at the time it chose.